EFS service doesn't begin partway through onboarding for someone who applies to Anthropic themselves. The platform handles them as a customer without Enterprise Frontier Safeguards (EFS) until it reaches the point of putting their user profile ID on every Claude API request, which is the fifth and last step. The usual eligibility check, the creating and marking of the profile, and the approval wait are all replaced here by the flow for customers who apply to Anthropic.